**Specification: a stream handler for compaction responses**

*Scope.* This handler processes streamed responses to on-demand compaction requests on the Claude API. On-demand compaction is in beta under the `compact-2026-09-04` header. Such a request carries `"compaction": {"type": "summarize"}` and yields a `compaction` block, which is a signed summary of the conversation.

*Expected events.*

| Event | Handling |
|---|---|
| `content_block_start` | Carries the complete `compaction` block. Capture it here. |
| `content_block_stop` | Follows the start event. Mark the block as finished. |
| `ping` | May arrive before or between the two events above. Skip it. |
| `content_block_delta` | Not sent for the block. Do not wait for it. |

*Requirement 1: no accumulation.* A handler that builds its result by concatenating deltas ends up with nothing, because the block arrives whole in the start event. The handler must read the block from that event.

*Requirement 2: store the block intact.* The captured object has a `type`, a `content` field with the summary as readable text, and a `signature`. The handler may show the summary in a debug view, but the stored copy must match what the API returned, since later requests have to send it back unmodified.

*Requirement 3: record what the block covers.* The API summarizes all messages in the request, and it does so once. The handler must therefore report the full list of messages that were sent, so that the history layer can replace them. On subsequent requests Claude receives the summary where those original messages stood.